**Q: I've used grant databases for years and they all seem to show the same large programs. How does the Granted plugin for Claude say it differs?**

Granted's marketplace listing makes much the same observation, saying that most databases cover the big programs. It claims that Granted also surfaces "the long tail," its term for smaller and less visible funding. Three kinds are named: niche state grants, small family foundations and hyper-local opportunities. According to the listing, nonprofits never find these opportunities because no single database indexes them all. The long tail is presented as an addition to the big programs rather than a replacement for them. This comparison with other databases is the listing's own claim about the plugin.